**Q: I'm fairly new to building agents. How do I tell Claude Haiku 5.5 how much room it has to work with as it loops through tool calls? Someone said the platform slips that in automatically.**

That person is probably thinking of context awareness tags. They aren't injected on Claude Haiku 5.5, which is a change from Claude Haiku 4.5, so advice written for the older model doesn't apply here.

To give Claude Haiku 5.5 an explicit budget for an agentic loop, meaning the repeated cycle of calls that your agent runs to finish a job, use task budgets. Task budgets are in beta, so keep that status in mind when deciding how much of your agent's design should depend on them.